**How do I point the Claude API at my MCP server in Go?**

My MCP server is reachable at a URL. What struct do I fill in so a request knows about it?

**Answer:** With the MCP Connector, a beta feature, servers go in the `MCPServers` field of `anthropic.BetaMessageNewParams`. Each element is an `anthropic.BetaRequestMCPServerURLDefinitionParam` with a `URL` and a `Name`:

```go
MCPServers: []anthropic.BetaRequestMCPServerURLDefinitionParam{
    {URL: "https://mcp.example.com/mcp", Name: "my-server"},
},
```

Both values are written as plain strings. The `Name` is what the `BetaMCPToolsetParam` in `Tools` must repeat as its `MCPServerName`, and that toolset entry is required. Send the request with `client.Beta.Messages.New` from the Anthropic Go SDK, with `anthropic.AnthropicBetaMCPClient2025_11_20` in `Betas`.